**The cap went up and only some jobs woke**

An editor at a comics publisher interrupted a continuity check across back issues around the time the session hit its spending cap. The developer raises the cap, but the check stays still.

The check is a workflow run in Claude Managed Agents (beta), one execution of a program that the agent wrote to run many agents. At the session's budget, every open run pauses and the session reports `idle` with `budget_reached`. In that state a `user.message` returns 400. Raising or removing the budget lets the session accept messages again and resumes the runs that the budget paused.

A run that a `user.interrupt` also paused is the exception: the budget change doesn't resume it. After changing the budget, the app should send a `user.message` asking the agent to continue its runs. Delay has a cost, since a paused run's lifetime keeps passing and it can end with `timeout_error`.